**Q: Doesn't Summary Indexed Documents mean sending Claude every page of every file just to build the index?**

It doesn't. In Summary Indexed Documents, the document-level Retrieval-Augmented Generation (RAG) approach in the Claude Cookbook guide "Summarization with Claude" (August 7, 2024), only a subset of each document's text is queried and quickly summarized. The guide's Python example inserts a slice of the document into its summarization prompt for `claude-sonnet-5-5`, on the reasoning that the initial ranking doesn't need much information:

```
Sublease agreement text:
{content[:2000]}...
```

One constraint applies to the results: all of the summaries must fit within the context window of your language model. The guide treats that check as a step of its own, called context window optimization.